`client.beta.environments.work.worker(...)` is a factory method in the Managed Agents (beta) Python and TypeScript SDKs. It returns `EnvironmentWorker`, the worker class for self-hosted environments, which can also be imported directly (in Python, from `anthropic.lib.environments`). The factory shares the `environments.work` namespace with three other client methods: `poller`, `stats`, and `stop`.